Maryland Community Compass, the State of Maryland's free neighborhood development platform, reports two measures of its use in its Claude marketplace listing. According to that listing, the platform has served tens of thousands of users since December 2025. The listing also says that, over the same period, it has helped guide millions of dollars in state funding. Both figures are given as rough magnitudes.